A project in the Anthropic SDK for TypeScript's ecosystem tests can be skipped for lacking a tool or for running on too old a Node version. When a needed binary such as `deno` is absent from `PATH`, the runner passes over the project, with one exception: a project named on the `pnpm test:ecosystem` command line is not skipped. The binaries are declared in the `requires` field of `project.json`, for example `["deno"]`. The Node version floor is declared in the optional `minNodeVersion` field.